**Getting a 404 on installation_settings for a Plugin one of our members owns. The ID is right. Why?**

That 404 is expected. `GET /v1/organizations/plugins/{plugin_id}/installation_settings`, the List Plugin Installation Settings endpoint of the Claude API's Plugins API, works for organization-owned Plugins. A member-owned Plugin has shares instead of installation settings, so the path has nothing to list and answers 404 even when the Plugin ID is valid. Code that loops over many Plugins in a Claude Enterprise organization should account for this and not read the 404 as proof of a bad ID. An `organization_id` value that the key is not allowed to read also produces a 404 on this endpoint.